On his laptop, a game developer is testing an MCP server that reports level-editor data. The machine has no OIDC identity provider, so there is no identity token for automated provisioning, yet he still wants to try a tunnel to Claude Platform.

The manual flow for MCP tunnels (research preview), which skips programmatic access, covers this and is also the flow intended for local development and testing. It starts from a tunnel created in the Claude Console, and he performs three jobs himself. First he gets the tunnel token from the Console. Next he generates a certificate authority (CA) and a server certificate. Finally he registers the CA in the Console.

Docker and Docker Compose must be installed, as in any Compose deployment of the tunnel stack. The manual flow adds one more requirement: `openssl` version 1.1.1 or later.